**Comparing two prototypes side by side**

For a hackathon demo of a travel packing-list generator, two teammates built the same app, one on Amazon Bedrock and one on Claude Platform on AWS. Their comparison slide has an empty row titled "who handles the prompts."

The answers differ. On Bedrock, AWS is the data processor, Anthropic does not retain inference inputs or outputs, and Anthropic's Zero Data Retention (ZDR) program does not apply. On Claude Platform on AWS, Anthropic processes inference data as an independent data processor, and ZDR is available on request through the Anthropic account representative, under the first-party Claude API policy. One entry is shared: the data retention requirement for Covered Models, a group that includes Claude Opus 5.6, applies on both platforms. Choosing either prototype leaves that requirement in place for such a model.